How much of your Claude API traffic gets logged by the Anthropic Python SDK depends on one environment variable. A single line per request corresponds to the level `info`. Seeing request bodies too, prompts included, corresponds to `debug`; logs at that level can contain credentials and must stay private. Either way, the output goes through the standard library `logging` module, and the variable that selects the level is `ANTHROPIC_LOG`.

```bash
export ANTHROPIC_LOG=info
```